The department-specific guidelines in the applying-brand-guidelines skill's sample REFERENCE.md, in Anthropic's claude-cookbooks repository, give Finance and Legal at the fictional Acme Corporation three rules each. Finance always right-aligns numbers in tables, puts negative values in parentheses, as in ($1,234), and includes data source citations. Legal uses numbered sections (1.0, 1.1, 1.2), includes document control information, and applies a "Confidential" watermark when needed.